**Q: Browser Use Demo in claude-quickstarts: how do I run every test and see how much of the code they exercise?**

The whole suite of Anthropic's Browser Use Demo runs with one command:

```bash
pytest tests/
```

To measure coverage as well, add two options. `--cov=browser_tools_api_demo` names what is measured, and `--cov-report=html` asks for the report in HTML form:

```bash
pytest tests/ --cov=browser_tools_api_demo --cov-report=html
```

Once the run finishes, open `htmlcov/index.html` to view the coverage report. Note the name given to `--cov`: it is `browser_tools_api_demo`, which differs from the demo's directory name in the repository, `browser-use-demo`.